**Trying to limit how long the advice gets. Where does `max_tokens` go on a Managed Agents advisor?**

Nowhere, because that field does not exist on this surface. In Claude Managed Agents (beta), the advisor is the model that the primary thread consults mid-turn, and its configuration has exactly two fields, `type` and `model`. It is a member of its own inside the agent's `multiagent` block:

```json
"multiagent": {
  "type": "multiagent_20261001",
  "advisor": {"type": "enabled", "model": "claude-opus-5-6"}
}
```

Setting `type` to `enabled` turns it on, and `model` takes the ID of the advising model. `max_uses` and `caching` are absent as well. Advisor-side prompt caching happens automatically, so nothing needs to be configured for it.